# Questions and answers: SDK and CLI tooling on Claude Models on Google Cloud (Anthropic managed)

Some client tooling behaves differently on the Google Cloud platform operated by Anthropic. Self-hosted sandboxes and user profiles are two affected features.

**Can I start a self-hosted sandbox worker with `ant beta:worker`?**
No. Self-hosted sandboxes are available in beta, but neither that command nor the SDK worker helpers is supported here. You write the worker yourself against the Environments Work endpoints.

**Which credential does that worker use?**
It authenticates with Google Cloud credentials, not with an environment key. Its sessions also have no access to memory stores.

**Which user profile operations can I call?**
Create, retrieve, list and update work. Delete isn't listed in the documentation for this platform. Make the calls with the latest SDK client or against the organization-level base URL.

**Why does my Ruby profile call raise `NotImplementedError`?**
Ruby SDK versions before 2.3.0 raise that error for user profile calls here. Upgrading to the latest client is the fix.

**What about Go?**
Go SDK versions before 2.3.0 have only `client.Beta.UserProfiles`.

**Why do profile calls fail from my other clients?**
Several older clients route them to the workspace URL. That happens with PHP before 1.3.0, Java before 3.3.0, Python before 2.3.0, C# `Anthropic.GoogleCloud` before 1.0.1, and TypeScript `@anthropic-ai/google-cloud-sdk` before 1.1.1.